**We're rewriting our Console-made federation rule as an API call. If I leave the lifetime out, do I get the same value as before?**

No, the two paths have different starting values. The Claude Console's Connect workload wizard for Workload Identity Federation prefills `token_lifetime_seconds=600`, together with `oauth_scope=workspace:developer`. An API request that omits `token_lifetime_seconds` receives the API default of 3,600 seconds instead.

So if you accepted the wizard's prefill and want identical behavior, set `token_lifetime_seconds` to 600 explicitly in the request. The wizard's values are suggestions that you can edit: adjust the scope or lifetime when your workload needs something different. A rule's `token_lifetime_seconds` can range from 60 to 86,400.